**Incident triage order in the `incident-triage-runbook` skill**

The `incident-triage-runbook` skill belongs to the "Ship Your First Managed Agent" workshop in Anthropic's GitHub repository anthropics/cwc-workshops. The workshop is a sample, marked as not maintained, that builds an SRE (site reliability engineering) agent on Claude Managed Agents for a fictional e-commerce stack. The skill is the SRE team's runbook for production latency and error-rate incidents, and its description says to use it for an incident, a latency spike, elevated error rates, or a question of the form "what caused X" about a production service.

Deploys come before logs in this runbook. The agent's first action is to pull the deploys from the last 6 hours, and the instruction is blunt: "Don't open the log first." It then compares the deploy timestamps with two metrics of the paged service, `p99_latency_ms` and `error_rate`, and states the gap between the deploy and the metric's movement. The runbook's illustration of such a statement is "deploy 14:31, p99 moves 14:33".

A deploy whose timing matches is then examined directly. The agent pulls its diff, reads it, and checks it against the changes that have hurt the team before, which the runbook lists in rough order of how often they occur:

1. a per-row query where there used to be a batch
2. a cache decorator removed "temporarily"
3. a new query with no index
4. a blocking call in an async handler
5. a retry loop with no backoff

Only after reading the diff does the agent grep the log, and the purpose of that search is to confirm a hypothesis. The runbook puts it as "Don't grep to fish." Anyone who changes this order is asked to explain why in #sre.